**`PreToolUse`, `PostToolUse` and `Stop` in Claude Code subagent frontmatter**

`PreToolUse`, `PostToolUse` and `Stop` are the most common hook events for a Claude Code subagent's frontmatter. The matcher input is the value that a hook's `matcher` is compared against.

| Event | Matcher input | When it fires |
| :- | :- | :- |
| `PreToolUse` | Tool name | Before the subagent uses a tool |
| `PostToolUse` | Tool name | After the subagent uses a tool |
| `Stop` | (none) | When the subagent finishes |

At runtime, Claude Code converts a frontmatter `Stop` hook to `SubagentStop`.